**Viewing and adjusting a workspace's rate limits from Python**

To see the rate limits on a workspace you need its ID, and a GET on /v1/organizations/workspaces/{workspace_id}/rate_limits yields `SyncPageCursor[BetaWorkspaceRateLimit]`. Changing one limit needs a second ID, since the POST goes to /v1/organizations/workspaces/{workspace_id}/rate_limits/{rate_limit_id} and yields a single `BetaWorkspaceRateLimit`. The Anthropic Python SDK provides both operations in beta, as `list` and `update` on `client.beta.organization.workspaces.rate_limits`.

```python
# client: an Anthropic Python SDK client; params: request parameters
page = client.beta.organization.workspaces.rate_limits.list(workspace_id)
limit = client.beta.organization.workspaces.rate_limits.update(
    rate_limit_id, workspace_id=workspace_id, **params  # workspace_id is keyword-only
)
```